At Rosalind's company, time-series data lives in one monitoring system and logs in another, and the two accept different protocols. She assumed she'd need a relay to split Claude Code's telemetry between them.

Claude Code can route the two signals separately. She turns telemetry on, enables both OTLP (OpenTelemetry protocol) exporters, and gives each signal its own protocol and endpoint through per-signal variables, all set before running `claude`:

```bash
export CLAUDE_CODE_ENABLE_TELEMETRY=1
export OTEL_METRICS_EXPORTER=otlp
export OTEL_LOGS_EXPORTER=otlp
export OTEL_EXPORTER_OTLP_METRICS_PROTOCOL=http/protobuf
export OTEL_EXPORTER_OTLP_METRICS_ENDPOINT=http://metrics.example.com:4318/v1/metrics
export OTEL_EXPORTER_OTLP_LOGS_PROTOCOL=grpc
export OTEL_EXPORTER_OTLP_LOGS_ENDPOINT=http://logs.example.com:4317
```

With this configuration, metrics travel over `http/protobuf` to the metrics host, while events and logs go over `grpc` to the logs host. Rosalind replaces the example addresses with her own two backends.